So that verification time is spent where it matters, citations from different origins get different labels in Anthropic's plugin for law school clinics. The tags `[verify]` and `[verify-pinpoint]` mark a citation that came from web search or from the model's own knowledge; nobody should rely on it until it has been checked against a primary source. A source tag, by contrast, marks a traceable citation retrieved via CourtListener or Descrybe, the plugin's legal research connectors. This tiered scheme belongs to Claude for Law School Clinics, the `legal-clinic` plugin of the claude-for-legal repository.